**Q: I always freeze up writing blurbs. How long should the summary text in my Claude Code plugin's manifest be, and what should go in it?**

The field is `description` in `plugin.json`, a string that briefly explains the plugin's purpose and functionality. The manifest reference in Anthropic's plugin-dev plugin recommends 50-200 characters. It advises focusing on what the plugin does rather than how, using active voice, mentioning key features or benefits, and staying under 200 characters for marketplace display.

One of its good examples is "Generates comprehensive test suites from code analysis and coverage reports". It marks "A plugin that helps you do testing stuff" as bad, along with very long text that runs through every single feature.